**Which programs Claude Code must execute inside an organization's sandbox**

For Claude Code to work when a corporate launcher confines it on macOS, the sandbox has to let it run and read several executables. First is the engine itself, at the path Claude Desktop on 3P passes under `~/Library/Application Support/Claude-3p/claude-code/`. Shells follow: the user's login shell, `/bin/sh`, and `/bin/bash`, needed because `/bin/sh` runs it. Then come `/usr/bin/plutil`, the token-printing `apiKeyHelper` command, and tools such as `git` that users' commands call. Allow each by its resolved path. This list is the minimum run-and-read set, added to `process-fork` and Apple's `bsd.sb` profile.